At a community radio station, the programme director approved a command to publish `tonight.m3u` after reading the playlist. What went on air had three different songs.

The station's agent is a Claude Managed Agents session with async tools, so its other calls keep running while one waits for approval. A `user.tool_confirmation` with `"result": "allow"` covers the call's input and nothing more. Files, the shell's working directory and shell variables aren't part of it, and other calls can change them during the wait. The director approved a filename, and another call rewrote the file.

Design the publishing tool so that the track list itself is the input under review. Order isn't guaranteed either: a call that you allow can start while an earlier call still waits. If publishing must follow another step, hold back the confirmation or enforce the sequence in the station's own code.